**Questions about keys when you bring certificates to a Claude Enterprise MCP tunnel**

*Can the certificate authority (CA) use an RSA key?*

That depends on the certificate option. Under "Your own server certificate", the CA key can be RSA, provided it has 2,048 bits or more, or it can be ECDSA. Under "Your own CA", RSA isn't accepted: the key must be ECDSA, and it must have no passphrase.

*Which key should a brand-new CA get?*

Generate ECDSA P-384. An ECDSA CA key in general has to sit on one of three named curves: P-256, P-384, or P-521.

*Does the option change anything besides the key?*

It changes the lifetime rule. Any CA certificate must be inside its validity period. "Your own CA" also requires that more than 90 days remain before it expires.

*Is the server certificate's key held to the same rule as the CA key?*

It has a rule of its own, which applies only when you are the one issuing the server certificate. That key can be RSA at 2,048 bits or larger, or ECDSA on the named curve P-256, P-384, or P-521. A 1,024-bit RSA key is too small, and an ECDSA key on any other curve doesn't qualify.

*May the server key be protected with a passphrase?*

No. When you issue the server certificate for the MCP tunnel, you provide `tls.crt` and `tls.key`. Both files are PEM-encoded, and the key carries no passphrase.